The status line in a warehouse restocking agent used to read "Looking up supplier prices" between actions. Since the move from Claude Opus 5 to Claude Fable 5.2, it stays blank.

The narration changed block type. Claude Opus 5 returns text written between tool calls as `text` blocks. Claude Fable 5.2 returns it as progress-update `thinking` blocks, at most one before each tool call. An interface that shows only `text` blocks misses them.

Setting `thinking.display` brings the narration back, with two choices:

- `"updates"`, which is in beta, delivers the progress updates as text while reasoning stays hidden.
- `"summarized"` delivers both.

For a status line, `"updates"` matches the need. The developer then changes the rendering code to show the non-empty `thinking` blocks that sit between `tool_use` blocks.